During an architecture review, Marek raises a worry about embedding Zoom meetings in his company's Windows trading-desk tool. If the team hands its main window to a third-party library, he asks, will the library take that window over and replace the code that handles its messages?

The Zoom plugin's Custom UI architecture page answers this for the Zoom Meeting SDK for Windows. It says that Custom UI mode, in which the app supplies its own meeting window, is not "HWND hijacking". An HWND is the handle that identifies a window, and a WndProc is the procedure that processes a window's messages.

According to that page, the SDK creates child windows inside the app's parent window and renders into those children with its own D3D (Direct3D) pipeline. The app's window and its WndProc remain untouched, so Marek's existing message-handling code stays in place.